Before enabling artifacts, a Claude Enterprise organization should confirm that they are compatible with its own data policies, Anthropic advises in the Claude changelog. The reason applies to organizations that have Zero Data Retention for Claude Code: artifacts fall outside that arrangement. In the changelog's words, "ZDR doesn't cover artifacts, so check that they fit your data policies first."